The founder of a small logistics startup knows she wants an agent but cannot picture what one could do for her, and she worries about ending up with an improvised setup. The launch-your-agent skill, which helps technical founders build on Claude Managed Agents, addresses both concerns through instructions in its example bank.

When the interview opens, the bank tells Claude to offer the 2–3 closest archetypes as concrete examples of what an agent can be. Later, when Claude emits the build kit, it checks whether the founder's problem resembles an official cookbook. If it does, the instruction is to lift that cookbook's config shape, meaning its tools, resources and event flow, rather than invent one. The cookbook's link then goes into NEXT-DIRECTIONS.md as her "go deeper" reading.